The `worker-classification` skill in Anthropic's claude-for-legal employment-legal plugin is prospective only. It runs jurisdiction tests on a proposed engagement to classify the worker as employee, independent contractor, temp or vendor before work starts. It does not analyze an existing working relationship retroactively, and it does not advise on remediation if misclassification has already occurred. For existing relationships, the skill says to consult counsel.